Before any audio or video data flows from Zoom's media server, the client and server trade two messages on the media WebSocket. The client's message carries `media_params` and uses message type 3, and the server's answer uses message type 4. According to the partner-built Zoom plugin in anthropics/knowledge-work-plugins, these are the Media Handshake Request and the Media Handshake Response of Zoom RTMS, the two-phase WebSocket system that separates signaling from media.